**Q: When exactly do my `addTools()` and `removeTools()` calls reach the API? I'm debugging request order in the Anthropic TypeScript SDK.**

With the `inline-tools-2026-09-15` beta, the `BetaToolRunner` times them by when you made them:

- Changes made while you're handling a message are sent together as one `role: "system"` message, in the order you made them, right after that turn's tool results.
- Changes made before you start iterating follow the initial messages.
- After a paused turn (`pause_turn`), the turn is sent back as it came, and the changes go out with the request after that one.
- Changes still waiting when the run ends are never sent.

Several calls made during a single loop pass therefore appear in one system message.